**Design note: sign-in for an internal tool**

*Goal.* Members of our Claude Console organization should sign in to an internal tool with Sign in with Claude. The feature is in beta, so endpoints and behavior can change. It works through an OAuth app that we create in the Console.

*Option A: stay in testing.* A new app admits only the accounts on its **Test users** list, which tops out at 10 people. Everyone else is told that the app is in testing, and our tool gets `access_denied` if they come back to it. Offboarding is also not instant: after an address is deleted from the list, tokens that our tool already holds for that person might remain valid until their expiry. This option suits the build phase, but our team is larger than 10.

*Option B: limit the app to our organization.* Under **Who can link** on the **Settings** tab, we select our organization and save. An organization-only app needs no review to go live, and members can still sign in while a change is being reviewed. Outsiders can't sign in.

*Option C: publish to any Claude user.* On the standard path this means a review by Anthropic. The exception that could apply to us is invoiced billing: if Anthropic invoices an organization, its app is live the moment it's published, and later changes skip review.

*Decision.* Use option A while building, then option B. One risk to record: opening the app to other people later can stop members from signing in until Anthropic approves it.